**`--ablation` in `claude plugin eval`**

`--ablation <mode>` is the `claude plugin eval` option for scoring against the no-plugin baseline, which means runs of a case without the plugin loaded. The two valid modes are `none` and `with-without`. When you leave the option out, the mode is decided per case. The command requires Claude Code v2.1.269 or later.

```bash
claude plugin eval --ablation with-without
```